`default_config` and `configs` shape the agent toolset, `agent_toolset_20260401`, in a sample GitHub agent for Claude Managed Agents (beta). The default enables tools with an `auto` permission policy, and two `configs` entries switch off `web_fetch` and `web_search`. The agent is named `'GitHub Agent'` and runs `claude-opus-5-6`. The relevant part in TypeScript, with the GitHub MCP entries omitted:

```ts
const agent = await client.beta.agents.create({
  name: 'GitHub Agent',
  model: 'claude-opus-5-6',
  tools: [
    {
      type: 'agent_toolset_20260401',
      default_config: { enabled: true, permission_policy: { type: 'auto' } },
      configs: [
        { name: 'web_fetch', enabled: false },
        { name: 'web_search', enabled: false },
      ],
    },
  ],
});
```